Viewing the trace of a Claude Managed Agents session requires a URL built from the session ID and the workspace of the API key. If that key belongs to the Default workspace, the workspace segment is `default`; otherwise it must be the workspace ID. The Default form is `https://platform.claude.com/workspaces/default/agents/sessions/<session ID>`. This Go snippet assembles it for a session created with the Anthropic Go SDK's `client.Beta.Sessions.New`.

```go
workspace := "default" // use your workspace ID if the key is not in the Default workspace
fmt.Printf("Trace: https://platform.claude.com/workspaces/%s/agents/sessions/%s\n", workspace, session.ID)
```